**I came across something called Dovetail on the Claude marketplace. What is it supposed to do for me?**

Dovetail is a plugin on the Claude marketplace, and its purpose is to connect your customer intelligence to Claude. The listing describes the aim in two lines. The tagline reads "Turn scattered feedback into decisions grounded in customer evidence," and the description says the plugin will "put real customer data behind every answer." Both of those are claims the listing makes about itself. The listing page has an "Add to Claude" button for adding the plugin, and it names nine tools that the plugin provides, among them search_workspace and get_project_highlights.